**Recognizing a Slack channel among a Bundle's targets**

When a Claude Tag Bundle is attached to a Slack channel the organization owns, the Claude API describes that attachment with an object like this one from the documented example:

```json
{
  "id": "id",
  "created_at": "2019-12-27T18:11:19.117Z",
  "slack_channel_id": "slack_channel_id",
  "type": "slack_channel"
}
```

The `type` value `"slack_channel"` marks it as a channel, and `slack_channel_id`, `id` and a `created_at` timestamp accompany it. Objects of this kind are Bundle Targets, returned in the `data` array of the beta List Bundle Targets endpoint.